A button or command that seems to be missing from Claude Code in VS Code calls for two checks. The extension may be older than the minimum version for that feature or command, so open the Extensions view and update it. Alternatively, the control may depend on a setting, either requiring it or changing along with it. The setting to look at is called **New Look**.